**Q: What does the `lint` command in the `code-quality` sample actually ask Claude to do? I'd like to model my own on it.**

`commands/lint.md`, from the sample Claude Code plugin in the `plugin-structure` skill of `plugin-dev` (repository `anthropics/claude-plugins-official`), instructs Claude to detect the project type and installed linters, run the appropriate ones (ESLint, Pylint, RuboCop, etc.), collect and format the results, and report issues with file locations and severity. Issues are to be grouped into three levels:

- Critical issues (must fix)
- Warnings (should fix)
- Style suggestions (optional)

Each issue is to be shown with its file path and line number, a description, and a suggested fix if one is available.